A draft script for an esports-commentary service contains two nested loops, one over regions and one over workspaces. It is meant to collect every case that Anthropic has sent for review. The service uses Claude Platform on AWS, and its author fears missing a case from a region that was left off the list.

Both loops can go. With the Safety Cases API, which is in beta on Claude Platform on AWS, each region's base URL returns the Safety Cases of every region, so any one of them will do. The `anthropic-workspace-id` header isn't needed either.

What remains is a single listing against one base URL, authenticated with AWS credentials and sent with the `anthropic-version` header. The Compliance API must be on, and the IAM principal needs the Safety Case actions plus the two AWS STS actions. The Safety Case actions cover every workspace, so few principals should have them.